A language-learning app switched its practice dialogues from plain text documents to custom content documents. Since then, the panel that shows which part of a dialogue backs an answer from `claude-opus-5-6` has stayed empty. The code only handles `CitationCharLocation`, the type for plain text.

Custom content documents have their own citation type in the Claude API C# SDK: `CitationContentBlockLocation`. It supplies the quoted words in `CitedText` and locates them by block, through `StartBlockIndex` and `EndBlockIndex`. Adding a case to the `switch` over the `TextCitation` union covers it:

```csharp
switch (citation.Value)
{
    case CitationContentBlockLocation b:
        Console.WriteLine($"{b.CitedText} (blocks {b.StartBlockIndex}-{b.EndBlockIndex})");
        break;
}
```

Each `citation` comes from `TextBlock.Citations`, which is null when a block cites nothing. Code that prefers accessors can call `TryPickCitationContentBlockLocation` on the entry instead. Both names have `Citation` in the singular.